BlockchainQuery, a free blockchain data plugin in the Claude marketplace, lists nine tools for the EVM (Ethereum Virtual Machine) protocol, which covers Ethereum, Arbitrum, Base, Polygon, Optimism and 35+ more networks. Each name starts with `evm_`:

```
evm_call
evm_get_balance
evm_get_block
evm_get_transaction
evm_get_receipt
evm_get_logs
evm_estimate_gas
evm_get_token_info
evm_call_contract
```

No other protocol has as many tools in the plugin's listing.